**Q: I've run contract playbooks for years and I'm wary of tools that change them quietly. Once I choose Accept on a proposal in review-proposals, the change is written straight away, isn't it?**

It isn't. Choosing Accept is followed by a separate confirmation step. In the Commercial Counsel plugin (`commercial-legal`) from anthropics/claude-for-legal, the `review-proposals` skill tells Claude that for Accept or Edit it must show the exact diff before writing anything to the team's practice profile, `~/.claude/plugins/config/claude-for-legal/commercial-legal/CLAUDE.md`. The skill's instruction reads: "Only apply after the attorney explicitly confirms." The rule covers both a playbook update proposal accepted as it stands and one that has been edited.